**Is the `.claude` folder optional when I scaffold with `/new-sdk-app`? I think it is, but I want to be sure.**

You have it right. In the setup plan that the agent-sdk-dev plugin's `/new-sdk-app` command lays out for a new Claude Agent SDK application, creating the `.claude/` directory structure is the sixth step, and it is labeled optional. Claude is told to offer it to you. The directory is meant to hold agents, commands and settings.

As part of the same step, Claude asks whether you want any example subagents or slash commands. Both the directory and the examples come to you as choices during setup.